`inference.credentials.send_as` chooses the header in which a self-hosted Claude Managed Agents server sends your model gateway's key under the `gateway` provider. Omit it and the key travels as `Authorization: Bearer <key>`. This block reads the key from the `LLM_GATEWAY_KEY` environment variable and places it in `x-api-key` instead:

```yaml
inference:
  credentials:
    supplier: env
    env: { var: LLM_GATEWAY_KEY }
    send_as: { header: x-api-key }
```